The performance-report skill in Anthropic's Marketing plugin (knowledge-work-plugins repository) distinguishes five report types. A campaign report covers one specific campaign. A channel report looks at a single channel such as email, social, paid or SEO. Content performance examines how individual content pieces are doing. An overall marketing report is a cross-channel summary on a weekly, monthly or quarterly basis. A custom report has whatever scope the user defines.